**I'm confused. Our linked Console org has Enterprise Frontier Safeguards and the Compliance API shows as on, yet listing users gives me a 403 and my colleague gets a 400 saying it isn't enabled. Which one is right?**

Both are expected while your Claude Enterprise parent organization's Compliance API is off. In that state, only a few Compliance API endpoints, such as the Activity Feed, work for a linked Claude Console organization with Enterprise Frontier Safeguards. The ones for users, groups, roles, chats, files, and projects return errors, and the key decides which error.

- **403:** a Console Admin API key gets this because that key type can't carry the scopes those endpoints require.
- **400 "Compliance API not enabled":** a key holding the right scopes gets this one.

Swapping keys therefore only changes the error that you see.